**Q: One of my Claude API tools takes a deeply nested object with picky formatting. Is there a proper way to show Claude sample calls, and can that replace the description?**

There is a field for it: `input_examples`, an optional array in the tool definition. Every item is an example input object, and the examples are schema-validated, so each must be valid under the tool's `input_schema` (the JSON Schema describing its parameters).

Your case is the kind it suits. Consider it for tools with complex inputs, nested objects or format-sensitive parameters. It does not stand in for the `description`, though. A clear description matters most, so write that first and add examples as a supplement that shows Claude concretely how the tool is used.